# Decision Guide: Configuring a Zoom Virtual Agent Web Embed

A developer embedding Zoom Virtual Agent on the web has four environment variables to consider, according to the virtual-agent skill in the partner-built Zoom plugin for Claude (found in Anthropic's knowledge-work-plugins repository). The skill lists them under Web Embed Runtime as `ZVA_API_KEY`, `ZVA_ENV`, `ZVA_CAMPAIGN_ID` and `ZVA_ENTRY_ID`. The questions below show when each one applies.

**What key does the campaign SDK script use?**
It uses the Virtual Agent API key, and `ZVA_API_KEY` is the variable that holds it.

**Which region is the deployment in?**
`ZVA_ENV` records the answer. The choice is between `us01` and `eu01`.

**Will code switch between campaigns?**
If campaigns are switched programmatically, `ZVA_CAMPAIGN_ID` supplies the campaign identifier. The skill marks this variable as optional.

**Is campaign mode in use?**
When it is not, `ZVA_ENTRY_ID` provides an entry ID path. This variable is optional as well.

**Where are the relevant settings?**
Campaign and entry settings for Virtual Agent are in the AI Management area of the Zoom admin portal. Zoom Marketplace holds something different: the skill sends developers to the OAuth app there for Marketplace app credentials.

An embed deployed in `eu01` that does not use campaign mode could be configured as follows, with placeholders standing in for real values:

```bash
export ZVA_API_KEY="your_virtual_agent_api_key"
export ZVA_ENV="eu01"
export ZVA_ENTRY_ID="your_entry_id"
```

A `us01` embed that changes campaigns from code would set `ZVA_ENV` to `us01` and add `ZVA_CAMPAIGN_ID`.